**Switching a Zoom integration between its test app and its live app**

Once a project has one Zoom Marketplace app for development and another for production, it needs a way to move between their credentials. The Zoom plugin for Claude, in Anthropic's knowledge-work-plugins repository, does this with environment variables. Three values change per environment: the client ID, the client secret and the account ID. The production set, with placeholder values, looks like this:

```javascript
// .env.production
ZOOM_CLIENT_ID=prod_client_id_here
ZOOM_CLIENT_SECRET=prod_secret_here
ZOOM_ACCOUNT_ID=prod_account_id
```

A matching file called `.env.development` sets the identical variable names to the development app's values.